**We built our own in-house sandboxing system years ago. Would Claude Managed Agents work with it, or should we be looking at Kubernetes?**

Either route is open. Self-hosted sandboxes, a beta feature of Claude Managed Agents, let you build a worker on any sandboxing platform. The worker is a process on your infrastructure that serves a `self_hosted` environment's work queue: it claims a session, downloads the agent's skills and the session's memory stores, runs each tool call that Claude requests, and posts the result back.

If you choose Kubernetes, Anthropic's documentation says to use its Helm chart, which is one of the ways to launch one sandbox per session. Requests need the `managed-agents-2026-04-01` beta header in both cases.